Two weeks ago, Amara saw Claude say in the design channel that it was using the organization's default settings. The message hasn't come back, so she tells her team that the channel's own instructions must be working now.

Her conclusion is mistaken. Claude Tag posts the notice "This channel is open to more than one Slack workspace" about once a month in each such channel, not on every reply. The notice concerns a channel shared across Slack workspaces, where Claude uses only the access and settings on the organization-wide **Slack** page. Replies there run under those same defaults even when no notice accompanies them. If Amara wants the channel's own configuration to count, she needs a channel that belongs to a single workspace.